**Where a denial shows up: three views of one Inference hooks verdict**

When the AI security server of a Claude Enterprise organization denies a request through Inference hooks (no other organizations have the feature), the decision surfaces in three places. The server is the HTTPS service that Anthropic calls for an allow or deny verdict, and it controls part of what each place contains.

| Place | What appears there | Field that matters |
|---|---|---|
| The end user's view | The explanation for the block, cut off at 500 characters | `deny_reason` |
| The Activity Feed | One `inference_hooks_request_denied` compliance activity for every denial | `reference_id` |
| The server's own records | Whatever the server stores about the verdict | `webhook-id` and `reference_id` |

The first view belongs to a person whose request just failed. Because that person is the reader and the text is truncated, a brief explanation that they can act on serves best.

The second view is Anthropic's record. The activity carries the `reference_id` that the server returned, which makes that value the join key between the feed and your system, provided the server saved it alongside the verdict.

In the third view, two identifiers divide the work. The `webhook-id` header, equal to `request_id` in the body, keys the stored records and removes duplicates. The `reference_id` answers a different question: which stored record matches a given denial in the Activity Feed.

A webhook failure, such as a timeout or a non-200 status, never becomes a deny. In that case the organization's failure handling setting determines whether the request is blocked or proceeds without inspection.